`added_as_context: true` is a marker that appears on certain `text` blocks in remote session transcripts from the Claude Compliance API. Claude's apps add some notes for the assistant to a user's message without showing them to the user, and some of these notes are withheld from the transcript. A withheld note comes back as an empty `text` block that carries `added_as_context: true`. Other added text is returned in full.